**Q: Could an engineer get around our managed plugin by pointing `--plugin-dir` at their own copy with the same name?**

The `--plugin-dir` flag in Claude Code loads a plugin from a local directory, and it does so for one session only. It doesn't outrank organization policy: an entry in managed settings overrides a same-name `--plugin-dir` copy from another source.

Managed settings are the policy file or server-delivered policy that every machine in the organization reads, and their `enabledPlugins` key names plugins in the form `plugin-name@marketplace-name`. The case you describe is a name conflict, where the local copy's name matches a plugin that the managed `enabledPlugins` names.